**Where an agency can process CUI with Claude**

An agency that wants Claude to work on Controlled Unclassified Information (CUI) is pointed by Anthropic toward an environment authorized at FedRAMP High, a level of the FedRAMP certification for cloud services. Anthropic says most of this information, though it does not say all, can be processed there. Two of the routes run through cloud providers, namely Amazon Bedrock and Google Cloud Vertex AI. The third is Anthropic's own FedRAMP High application, Claude for Government.